**A deleted route that survives a Helm upgrade of an MCP tunnel**

A route removed from the values of a Claude Enterprise MCP tunnel can still be present after `helm upgrade`, depending on how the values were supplied. The way to avoid this is to hand Helm the whole file through `-f values.yaml` on every upgrade. The option that can leave the deleted route in place, and which tunnel upgrades therefore leave out, is `--reuse-values`.